A job that sends a long document along with several images and expects a written answer fits the input and output types of Claude Opus 4.7, which reads both text and images and replies in text. Two limits bound such a request. The context window holds 1M tokens, and a response through the synchronous Messages API tops out at 128K tokens, the value listed as max output for Opus 4.7.